**`PreToolUseHookInput`**

`PreToolUseHookInput` is the TypeScript Agent SDK input type for the `PreToolUse` hook event. It extends `BaseHookInput` with `hook_event_name` fixed to `"PreToolUse"`, a `tool_name` string, a `tool_input` typed as `unknown` and a `tool_use_id` string. An optional `mcp_server` is present when the tool comes from an MCP server, which requires Agent SDK v0.3.274 or later.

```typescript
type PreToolUseHookInput = BaseHookInput & {
  hook_event_name: "PreToolUse";
  tool_name: string;
  tool_input: unknown;
  tool_use_id: string;
  mcp_server?: McpServerProvenance;
};
```